**Q: I'm new to Claude and working through Anthropic's GitHub courses. Am I right that Prompt evaluations comes near the end, just before the one on tools?**

That's correct. The anthropics/courses repository holds five courses, and Anthropic's suggested order puts Prompt evaluations fourth:

1. Anthropic API fundamentals
2. Prompt engineering interactive tutorial
3. Real world prompting
4. Prompt evaluations
5. Tool use

Following that order, you would first learn the essentials of the Claude SDK, then key prompting techniques, then how to incorporate those techniques into complex, real world prompts. Prompt evaluations then teaches you to write production evaluations that measure the quality of your prompts, and Tool use finishes the sequence by teaching how to implement tool use in your workflows with Claude.